In an Enterprise organization with HIPAA enabled, a Claude Code user may find browser automation switched off, since off is the default there. Data that goes to third-party sites through the browser extension falls outside the Business Associate Agreement (BAA) between the organization and Anthropic. Enabling the extension takes someone with the Owner role, and the place to do it is **Organization settings > Claude in Chrome**.